**SSH key stored in WSL and the Claude desktop app**

Someone on Windows who keeps their SSH key and config inside WSL (Windows Subsystem for Linux) will find that the Claude desktop app doesn't use them when adding a Claude Science machine over SSH. Keys and config on the WSL side are ignored by the app. The fix is to make a copy of the key on the Windows side, placing it in the `.ssh` folder inside your Windows user folder.